Data that never shows up on screen prompts three checks: log the API response on the frontend side, compare the data structure with what is expected, and confirm that async operations finish. A frontend that cannot reach its backend prompts four: the CORS configuration, the two ports (written `<frontend_port>` and `<backend_port>`), a curl test of the endpoint done first, and the exact error in the Network tab. These lists are the integration part of Step 3 in `prompts/DEBUGGING_GUIDE.md`, the coding agent's debugging prompt in the archived repository anthropics/riv2025-long-horizon-coding-agent-demo.